The renewed certificate is on disk, yet the running stack on a commercial laundry service's extra machines hasn't picked it up. The developer swapped the files with `install` and left Claude's path to the pickup-scheduling tools running to avoid a restart.

A running proxy in a Claude Enterprise MCP tunnel doesn't see a file that `mv` or `install` replaced. After each renewal or new certificate authority (CA), the added Docker Compose hosts, which use the first host's certificate, are updated one at a time:

1. Copy `data/tls.crt` and `data/tls.key` from the first host.
2. Give both files owner `65532` and mode `0600`, and delete any transfer copy.
3. Create both containers again so that the new files load.

He completes all three steps on one added host before starting the next. Requests fail when a host's copy expires.